A developer building a 3D-printing assistant tracks slicing jobs with her own labels: queued, processing, done and crashed. She wants to tell the model that a job is unfinished and asks which labels the API understands.

Async tools on the Messages API (Claude Opus 4.8 and newer) put that state in the `status` field of a `tool_result` block. The field has three values: `running`, `completed` and `failed`. With `running`, the call is still in progress and accepts more results. The other two end the call, `failed` with an error.

So queued and processing map to `running`, done maps to `completed`, and crashed maps to `failed`. Only `running`, sent as the first result, makes a call async; the word "processing" in `content` with no `status` is a final result. Requests that hold a running result also need the wait tool, `wait_20261101`, in `tools`.